Claude Tag read-only mode locks which Bundle has on-call status but not where that Bundle sits. While the mode is on, claude.ai and Slack refuse turning a Claude Tag Bundle into the on-call Bundle or back into a normal one. Attaching, detaching, and deleting remain open to people for both the on-call Bundle and a channel's own Bundle, wherever they're attached. The Claude Tag API is in beta and limited to Claude Enterprise organizations.